**A line-anchored pattern that stops firing in an Inference hooks policy**

A regular expression beginning with `^`, or one that crosses line breaks, may pass over tool output that it was written to catch. In Inference hooks, available to Claude Enterprise organizations only, late output from async tools can reach the verdict server with a prefix on every line, and a result can include an inserted header. Where possible, search within a single line instead. The header and prefixes are short text that the API adds to the transcript for Claude.